**What constraints come with a resumption token?**

*I'm new to this and sketching a design. I'd like to save the token from an unfinished turn, tweak the request a bit, and resume whenever it suits me. Is anything limited?*

Yes. Resumable Messages (beta) sets request rules and limits on which fields can change in a resuming request, how long the token lives, how large it is, and which stops come with no token.

If a field, beta header, user profile, or block differs from what the token allows, or `max_tokens` is too low, you get a 400 `resumption_request_changed`; correct it and send the same token. An expired token returns `resumption_token_unusable`. With no usable token, retry an earlier resuming request before its token expires, start again, or ask Claude to continue.